**Q: Am I right that a parameter sweep in Claude for Manufacturing asks for confirmation before it starts producing variants?**

Yes. The `design-space-explore` skill, which generates CAD variants in Autodesk Fusion by changing the parameters of an open model, shows you the resulting variant count and waits for a yes before it runs a single one. The plugin's README gives the reason: a live CAD connection makes 3,000 variants as easily as 30.

Once the sweep runs, every variant comes out in the shape that `trade-study-report` reads. That partner skill compares design options and ranks them. Variants that failed to regenerate are included in the output along with the ones that succeeded.